Long lesson plans are what a teacher-support app produces, around 3,000 tokens each from Claude Sonnet 4.6. Its developer knows that cached prompts are weighted in special ways and suspects that generated text has similar multipliers against the company's reserved allowance.

Output is simpler. Against Priority Tier capacity, the tokens-per-minute commitment some organizations hold on the Claude API, each output token counts as 1 token. A 3,000-token plan uses 3,000 tokens of output capacity.

There is a single exception: requests using US-only inference (`inference_geo: "us"`) on Claude 4.6 and later models count 1.1 tokens per output token. With that setting on Claude Sonnet 4.6, the same plan would use 3,300. Priority Tier is limited to existing commitments, which can no longer be purchased, and service tiers are legacy.